A platform that serves Claude to its own customers from a Google Cloud project needs both Anthropic and Google to switch on Enterprise Frontier Safeguards (EFS, in beta) for it. Anthropic's side is a setting in the Verification Portal: go to **Programs**, then **Enterprise Frontier Safeguards**, and find the project that calls Claude in the **Google Cloud projects** list. The Anthropic account team handles a project that isn't listed. Google's side comes afterward and is also requested through the Anthropic account team. These steps begin EFS project enrollment on Claude Models on Google Cloud (Google managed).